The election key in MCP App supersession, the pattern that leaves only the newest widget copy active in a Claude conversation, is a `{createdAt, seq}` pair that the server stamps on each tool result. `createdAt` holds server wall-clock time and `seq` is a monotonic counter. The pair is returned in `structuredContent`, the typed JSON payload slot of an MCP tool result, as in this TypeScript fragment of a tool's return value:

```ts
structuredContent: { items: list, seq, createdAt },
```